Years ago, a wedding venue's booking system was written in PHP, and its maintainer now wants Claude to draft replies to couples' inquiries. He has started building raw HTTP calls by hand because he assumes that ready-made libraries exist only for Python.

He can drop the hand-built wrapper. Anthropic offers client SDKs for the Claude API in eight languages: Python, TypeScript, C#, Go, Java, PHP, Ruby, and Rust. An SDK is a library that lets code in a given language call the API. PHP is on the list, so the booking system can stay in its current language and use the PHP SDK to send messages to Claude.

One of the eight carries a caveat: the Rust SDK is in beta. That status would matter only if he later added a Rust component.